**Decision guide: which step past chat fits a nonprofit workflow**

Anthropic's webinar "Claude for Nonprofits: Moving Your Workflow Beyond Chat" claims that the teams getting outsized value from Claude have taken at least one workflow beyond chat, and it aims to explain why work done in chat doesn't compound. A team that accepts this argument faces two choices: which step to add, and which workflow to start with.

**Choosing a step.** The webinar offers one example for each of its three steps past chat, and each example matches a recognizable situation.

- *Are staff re-explaining the program whenever they work on a grant?* The webinar's example here is a Project, which holds the team's grant context so that nobody has to describe the program again.
- *Does one colleague have a much better prompt than everyone else?* This matches the Skill example. A Skill codifies the team's best prompt so that everyone gets the good version.
- *Is someone pasting a CSV of donor data into the conversation?* The Connector example covers this case, because a Connector pulls the donor data straight from the source.

**Choosing a workflow.** For the question of where to begin, the webinar supplies an exercise. Attendees finish the session by opening their own Claude and pasting in a provided copy-paste prompt. The prompt examines the attendee's own Claude usage and says which workflow to move past chat first, so the recommendation comes from that person's work and not from the webinar's examples.